A worker that polls a self-hosted Claude Managed Agents server holds an environment key, which authenticates one environment's work queue and sessions. Creating that environment and its key is an administrative task done from the command line. On an Apple silicon Mac, or a Linux machine with an x86-64 or Arm processor, the admin CLI for this task is `cma-server-admin`.